Vault credentials in Claude Managed Agents (beta) are saved exactly as provided, and validation waits until session runtime. A vault is the collection of third-party credentials associated with an end user, and adding an entry to it does not confirm that the token or secret works. If a credential is invalid, an authentication or downstream error surfaces during the session. That error is emitted, but the session is not blocked from continuing.